A developer named Owen looks after a documentation site for an open-source mapping library. He's happy for Anthropic's ClaudeBot, the robot that collects web content for possible model training, to visit, but he'd like it to go easier on the server. He has started sketching a script to throttle requests by hand.

A two-line setting does what he wants. Anthropic supports Crawl-delay, a non-standard extension to robots.txt, as the way to limit crawling activity without blocking a bot. Owen adds this to his robots.txt:

```
User-agent: ClaudeBot
Crawl-delay: 1
```

The `User-agent` line names the bot that the rule addresses, and the `Crawl-delay` line sets the limit. Anthropic respects Crawl-delay where appropriate, as part of its aim to keep crawling from being disruptive. A complete block would use `Disallow: /` instead.